**Goal: Claude Opus 5.6's reasoning goes to my debug log, the answer goes to the user. What does that look like in Python?**

Request adaptive thinking with a summarized display, then loop over `response.content` and branch on each block's `type`. A block of type `"thinking"` holds its content in `block.thinking`, and a block of type `"text"` holds the answer in `block.text`. Keep `"display": "summarized"`, because thinking text is empty by default on Claude Opus 5.6.

```python
import anthropic

client = anthropic.Anthropic()

response = client.messages.create(
    model="claude-opus-5-6",
    max_tokens=16000,
    thinking={"type": "adaptive", "display": "summarized"},
    output_config={"effort": "high"},
    messages=[{"role": "user", "content": "What is 27 * 453?"}],
)

debug_log, answer = [], []
for block in response.content:
    if block.type == "thinking":
        debug_log.append(block.thinking)
    elif block.type == "text":
        answer.append(block.text)
```